**`Enter`, `Esc` and `Ctrl+C` after backgrounding with `←`**

`Enter`, `Esc` and double `Ctrl+C` are the three ways onward after `←` sends a Claude Code session to the background and opens agent view, the research-preview list of background sessions. `Enter` opens the session on the selected row. `Esc` undoes the switch and returns to the conversation you left; if `Still starting` appears, press `Esc` again in a moment. `Ctrl+C` pressed twice exits to your shell.